A developer at a furniture retailer has just finished installing an MCP tunnel in Claude Enterprise so that Claude can check warehouse stock. During setup she used a token, and she plans to leave it active in her notes in case the running install asks for it later.

That credential is the setup token, and she should have it revoked as soon as setup passes. A running install doesn't need it. Until the token is revoked or expires, whoever holds it can add or revoke a certificate authority (CA) on the tunnel. If the stack connects through a forward proxy that intercepts TLS, that proxy can read any setup token too.

She asks an Owner to revoke it under **Setup tokens** on the tunnel's page. Afterward, the Owner compares the installs' CA fingerprints with **Certificates** on the same page.